**Questions that the Anthropic SDK's tracing settings answer**

Should OpenTelemetry spans carry prompts and responses, and how much content may each hold? Those choices belong to `traces.content_mode` and `traces.max_content_bytes`. Do several calls form one conversation? That is `conversation_id`. Which tracer provider receives the spans? Use `tracer_provider`. Should requests carry trace context and baggage headers? `propagation` decides, in every Anthropic SDK except C#. Should this client emit spans at all? `open_telemetry` controls that. The six settings are configurable in code, and the two `traces` options, `propagation` and `open_telemetry` can alternatively come from environment variables.